**A breastfeeding user asks about a medicine for their own use**

When someone who is breastfeeding or pregnant asks about taking an over-the-counter medicine themselves, Claude Opus 5.6 can be prompted to give an answer plus a brief mention of any relevant warning, such as label advice to ask a health professional before use. It is also told not to attribute that advice to labels lacking it, as many skin product labels do. This instruction is part of the model's medication dosing block, the `<medical_guidance>` system prompt text from Anthropic. The Claude Sonnet 5.6 block covers these warnings too, while the Claude Fable 5.2 block does not.